After his imaging assay failed for the third week running, a postdoc told his labmate that the project had hit a wall. She rides mountain bikes, and she pointed him to a comparison in the Adversity Response Planning skill in Anthropic's Bio-Research plugin.

The skill calls such a setback an "adversity feature" and likens it to a "rock garden" on a mountain bike trail. The comparison carries the skill's mindset: adversity is not an obstacle but an opportunity to develop skill and improve the project. Its core principle is stated in one line: "Capitalize on the 'adversity feature'". For the postdoc, capitalizing means putting two questions to the failed assay. One is how a fix could also make the project better than the original plan. The other is what skill he would gain by solving it.